**Briefing: Results Reported in Anthropic's Copy.ai Case Study**

*Subject.* Copy.ai, a go-to-market (GTM) AI platform, uses Claude to help marketing teams generate content. When Anthropic's Claude Platform case study was written, the company was using the Claude 3 models Opus, Sonnet and Haiku.

*Headline figures.* The case study reported four results:

- Content output increased 4x.
- Content creation costs fell by 75%.
- Claude powered 40% of content generation.
- Brand voice consistency improved across content.

*Workload and cost.* Anthropic's account states that Copy.ai's Claude-powered tools let marketing teams produce four times the output for a quarter of the cost. That efficiency decreased companies' need for expensive outsourcing and reduced the overhead costs associated with content production.

*Publishing frequency.* Chris Lu, Co-founder at Copy.ai, described the change in terms of cadence. "We're seeing customers go from publishing one blog post a month to a blog post a day," he said. He called this "a massive difference in terms of content output and potential marketing impact."

*Quality.* Alongside volume and cost, the case study made claims about the content itself. It stated that Claude produced high-quality, creative content that minimized the need for extensive editing and revisions. It also described Claude models as adept at maintaining brand consistency and at uncovering creative angles that humans may overlook, which it said can completely change how a marketing team approaches its content strategy.